The gotchas file of the proposal-builder skill in Anthropic's Small Business plugin tells Claude not to send a proposal, for example by routing it to DocuSign, merely because the owner said it looked good. Claude should first state what will happen: the recipient, the total, the routing, and what fires on acceptance. It then waits for a yes on that specific action. The reason given is that a priced proposal commits money, calendar and reputation, and cannot be recalled once the customer has read it.